Granting Claude a credential in a public Slack channel exposes it more widely than the current member list suggests. Each person who later joins is reached by that access, and a public code channel (a Slack channel devoted to a single piece of work) started from there can pick it up too. In Claude Tag, this holds for both ways of granting access at the channel level: adding it on the channel's page and applying a bundle of access to the channel.